**Inherited limit or per-user override? A decision guide for Claude Enterprise admins**

Every member of a Claude Enterprise organization is governed by an effective spend limit, which the Spend Limits API resolves from a hierarchy of scope levels. A per-user override takes precedence. A member without one inherits from their group (where group-based limits are in use), their seat tier or the organization-wide default. The right tool depends on the goal.

**"Everyone on the design team should have the same ceiling."** A group limit suits this, provided the organization uses group-based limits. It works as a per-member default, so each designer who inherits it is gated against their own spend. The API reports this level with the `source` value `rbac_group`.

**"The design team should draw from one shared pot."** A group limit does not do this. It is not a pooled budget, and one designer's heavy month does not count against a colleague's limit.

**"One designer needs a different number from the rest."** Set a per-user override with `POST /v1/organizations/spend_limits`. The member is pinned to that limit whatever they would have inherited.

**"That exception should end."** Call `DELETE /v1/organizations/spend_limits/{spend_limit_id}`. The member returns to the inherited limit, but becomes unlimited if none exists, so confirm that there is something to inherit. Setting and deleting both need an Enterprise Admin API key with `write:spend_limits`.

**"We need a usage history before choosing any number."** The Spend Limits API shows period-to-date spend for each member. Usage and cost reports per user or by time bucket come from the Analytics APIs or the Usage and Cost Analytics API.